A bakery chain's developer likes to run the same change on every server in a loop. Today's change is a fresh token for the Docker Compose install, spread over an original machine and two extras, that gives Claude access to the oven-maintenance log under a wrong identifier.

Correcting the ID of a Claude Enterprise MCP tunnel treats those machines differently. The first host gets the edit to `TUNNEL_ID` in its `.env` and, if needed, a new connect token from the correct tunnel. An added host holds off on storing a connect token until a later step calls for it.

With the chain's own server certificate, that step comes during deployment: `.env` is corrected on each added host with a wrong value, because such a host still takes calls and fails them, and for a new ID a connect token is stored there. Changes are then applied one host at a time.